Checking how a project handles a topic against industry standards is the job of one example command in the plugin-dev plugin from Anthropic's claude-plugins-official repository. Claude is asked to describe the current state, lay out common patterns and recommended approaches, compare the two, and finish with recommendations that carry action items and priority and effort estimates. The topic arrives through the line `Research best practices for: $ARGUMENTS`, and the frontmatter sets `argument-hint: [topic]` and `model: sonnet`. The command-development skill names the file `.claude/commands/research.md`, invoked as `/research`:

```
> /research error handling in async operations
> /research API authentication patterns
```